**Q: I manage our Anthropic organization with Terraform. Is there a way to read what an RBAC role is allowed to do?**

Yes. The Anthropic Terraform provider, installed from the source address `anthropics/anthropic`, includes a data source named `anthropic_beta_rbac_role_permissions`. It lists the permissions of one RBAC (role-based access control) role. Its only required argument is `rbac_role_id`, a String holding the ID of the RBAC Role:

```hcl
data "anthropic_beta_rbac_role_permissions" "example" {
  rbac_role_id = "<ID of the RBAC Role>"
}
```

The permissions come back in a read-only list called `items`. The provider is in public beta, and Anthropic says that as development continues there may be breaking changes that require updates to your configuration.